Marisol runs a small pottery supply shop online. She already works in Claude most days, and she wonders whether a marketing tool exists that she can add to it so her website brings in more business. Browsing the Claude marketplace, she finds Ploy, which is listed there as a plugin. Ploy is an AI marketing platform, and its listing says it turns a website into a growth engine. The tagline at the top of the listing reads "Make your website self-optimizing. Grow revenue." Those are Ploy's own claims about its product. The listing page, at claude.com/marketplace/plugins/ploy, carries an "Add to Claude" button, which is how Marisol would add the plugin to Claude.